A project that a CTO had estimated at 4-8 months was finished in 2 weeks, according to Anthropic's guide "Building effective AI agents." The figure comes from a single enterprise customer, and the guide pairs it with a second one: onboarding developers took 1-2 days where it had taken weeks. Both results are attributed to Augment Code, a Claude-powered platform for navigating complex codebases.